**What obstacles did leaders cite for scaling AI agents in Anthropic's 2026 State of AI Agents Report?**

Three were listed, based on the late-2025 survey that Anthropic conducted with the research firm Material. Integration challenges came first at 46%, followed by data quality requirements at 42% and change management needs at 39%. Anthropic tied these to its view of the decision ahead. According to The 2026 State of AI Agents Report, the question facing leaders in 2026 was not whether to adopt AI agents but how to scale them strategically while addressing those three challenges.